Between parent meetings, a primary school teacher already has a Claude chat open for lesson planning. She would like to ask about her blood sugar and record her lunch in that same place, using ordinary sentences.

The Levels connector handles both wishes. Levels is the service that links her continuous glucose monitor, food logs and lab results, and its connector brings her Levels glucose, meal and lab data into Claude. It is listed in the Claude marketplace at claude.com/marketplace/plugins/levels, where the page offers an "Add to Claude" link. With the connector added, she can ask about her data in plain language and log entries from the chat. The listing sums it up in one line: "Use your Levels glucose, meals and lab data in Claude, and log from the chat."